Kenji maintains an old inventory program whose source files were saved years ago in Shift-JIS. He asks Claude Code to rename a variable in one of them, and the tool result begins with `File is not valid UTF-8`. His first worry is that the file was half-written and the Japanese comments are now garbage.

They aren't. Claude Code returns this message when Claude uses the Edit, Write, or NotebookEdit tool on a file whose bytes don't decode as UTF-8. It refuses the change and writes nothing, so Kenji's file is exactly as it was. The message lists the possible causes: a legacy encoding such as Windows-1252, Shift-JIS or GBK, UTF-8 with damaged or cut-off characters, or a binary file. This describes v2.1.299 and later. Before v2.1.299 Write could replace such a file, and before v2.1.296 Edit and NotebookEdit applied the edit.